**Carrying a summary into a fresh server-held conversation**

To shorten a conversation that the Claude Messages API stores, the application writes a summary itself and begins again from it. The summary travels as a plain message, and `system` and `tools` are sent once more because this is a create request, the first of a new thread:

```json
"messages": [{"role": "user", "content": "<summary written by your code>"}],
"thread": {"type": "create"}
```

This is the route for message threads (beta, header `message-threads-2026-08-12` on every request). The shortcut of pairing `thread` with a `compaction` block and the `compact-2026-09-04` beta header fails with a 400.